`dict[str, float]` in Python and `z.record()` in Zod both describe a dictionary field, and the Claude SDKs send such a field to structured outputs as an object with no keys. The field comes back as `{}`, and no error is raised. One fix is to list the keys explicitly. The other is an array of `{key, value}` items:

```json
{
  "type": "array",
  "items": {
    "type": "object",
    "properties": {
      "key": {"type": "string"},
      "value": {"type": "number"}
    },
    "required": ["key", "value"],
    "additionalProperties": false
  }
}
```

Structured outputs is the Claude API feature that holds output to a JSON schema.